Shortcut, the AI-powered spreadsheet tool from Fundamental Research Labs, enters a planning mode before it executes changes. In this mode Claude reviews the workbook, identifies issues, and asks clarifying questions. Once the plan is approved, Shortcut hands execution to a fresh Claude agent, which keeps the execution context clean and focused.